**Q: I keep seeing `create_skills_message` in the Claude Cookbook finance examples, but I can't find it in the Anthropic SDK. What is it, and what does it return?**

It's a helper function that the Python notebook "Claude Skills for financial applications" defines itself, and every document generation there goes through it. You pass the `Anthropic` client, the prompt, a skills list and a `prefix`:

```python
response, results = create_skills_message(client, prompt, skills, prefix="portfolio_analysis_")
```

Two values come back: the API response, and the results of downloading the generated files. The helper ends by handing `prefix` to `download_all_files`, a utility imported from the notebook's `file_utils` module:

```python
results = download_all_files(client, response, output_dir=str(OUTPUT_DIR), prefix=prefix)
return response, results
```

`OUTPUT_DIR` is the notebook's output folder, and `skills` is a list such as `[{"type": "anthropic", "skill_id": "xlsx", "version": "latest"}]`.